**What counts toward each maximum: MCP tunnels in Claude Enterprise**

The maximums for MCP tunnels in Claude Enterprise each come with a counting rule, and the rule often includes items that look inactive.

For credentials, the rule is that revocation frees a place and expiry does not. A tunnel can hold 20 connect tokens, which let tunnel clients connect, and 20 setup tokens, which let the setup component manage certificate authorities (CAs). A token that expired months ago still occupies its place until someone revokes it. CAs, which sign the proxy's server certificate, follow the same pattern with a much smaller ceiling of 2 per tunnel. One live CA plus one expired but unrevoked CA already fills the tunnel, and then claude.ai displays "Limit of 2 certificates reached" or setup fails.

For tunnels, archiving is what matters. An organization's ceiling is 10, applied to all tunnels that aren't archived. Each research preview tunnel in claude.ai is one of the 10. The message at this ceiling is "Limit of 10 tunnels reached".

For routes, nothing is exempt. All routes on a tunnel count toward the maximum of 100, those serving an OAuth authorization server included. A stack configured beyond 100 loses every route, because its tunnel client can't connect.

For tunnel clients, the unit is a pod or host that runs the tunnel stack. Four can be connected at a time, yet the number to run is three at most, totaled over all clusters and hosts, because a change can add one. Exceeding four doesn't always fail right away: a client may connect successfully and be refused at a later reconnection.